**Pre-launch checklist for an unattended Managed Agents run (Go SDK)**

Use this list before letting a Go program run a Claude Managed Agents session with nobody observing it. It assumes the agent uses the agent toolset, configured through `anthropic.BetaManagedAgentsAgentToolset20260401Params` and created with `client.Beta.Agents.New`.

1. **Confirm the SDK version.** The `auto` permission policy is available from Go SDK 1.72.0 onward.

2. **Check where the policy is set.** It belongs in the toolset's `DefaultConfig`, selected by `OfAuto`:

```go
DefaultConfig: anthropic.BetaManagedAgentsAgentToolsetDefaultConfigParams{
    PermissionPolicy: anthropic.BetaManagedAgentsAgentToolsetDefaultConfigParamsPermissionPolicyUnion{
        OfAuto: &anthropic.BetaManagedAgentsAutoPolicyParam{},
    },
},
```

3. **Read the event loop.** With `auto`, a tool call may pause until it is approved or refused, and the code that streams the session's events supplies the answer. For a run without an observer, that answer is `deny`. Remove any branch that answers `allow` to all paused calls.

4. **Count the web entries.** If the job does not need the web, the toolset's `Configs` slice should hold one disabling entry for each of the two web tools, `web_fetch` and `web_search`:

```go
Configs: []anthropic.BetaManagedAgentsAgentToolConfigParamsUnion{
    {OfWebFetch: &anthropic.BetaManagedAgentsWebFetchToolConfigParams{Enabled: anthropic.Bool(false)}},
    {OfWebSearch: &anthropic.BetaManagedAgentsWebSearchToolConfigParams{Enabled: anthropic.Bool(false)}},
},
```

5. **Record what the calls return.** `client.Beta.Agents.New` returns an object with `agent.ID` and `agent.Version`. `client.Beta.Sessions.New` returns one with `session.ID` and `session.Status`. Logging these four values shows afterward which agent version and session were involved.